In Anthropic's financial-services repository, the Task 3 workflow of the initiating-coverage skill requires a statistical summary in the comparable companies table and marks that requirement CRITICAL. The summary has five rows: maximum, 75th percentile, median, 25th percentile and minimum. Each is given for every numeric column, covering market cap, the valuation multiples, revenue growth and EBITDA margin.